A junior security operator is told to get Claude past Defender ASR on the company's Windows PCs using certificate indicators, but he has no certificate files and doesn't know where to find them.

They come from files he already has. For Claude Desktop on third-party (3P), he exports the certificates from two signatures: the one on the Claude Desktop installer, and the one on the agent helper that his devices run. The agent helper is the signed binary behind chats, tasks, and Code sessions.

Before adding a certificate as a Microsoft Defender for Endpoint certificate indicator, he checks its SHA-1 thumbprint against Anthropic's listed values: `60C2D9C51F09822FFF4F194DE9EEDB67451292D1` (issued October 2026) and `0D7581D2C51C59DF686C3000C70BF543F9F6C6CB` (issued October 2025). Each indicator matches only one certificate, so he needs one for each, plus another whenever Anthropic renews its signing certificate.